**The `/plugin` command in a Claude Code session**

`/plugin` opens Claude Code's plugin panel when typed in an interactive terminal session, starting on the **Discover** tab. Two aliases, `/plugins` and `/marketplace`, do the same thing.

```text
/plugin
```

The command does not work in a `claude -p` run. There, Claude Code replies that `/plugin` isn't available in this environment. The `claude plugin` shell subcommands install and manage plugins without opening the panel.